**Project tag limits**

Project tags, a beta feature of the Claude Admin API, have four numeric limits:

| What is counted | Limit |
| --- | --- |
| Active tag keys in an organization | 64 |
| Tags on a project after a request | 16 |
| Tag keys in one request to set tags | 64 |
| Active values on a tag key's list | 250,000 |

The count of 16 includes tags whose tag key is archived. The per-request count of 64 includes tag keys that are being removed.